Two tools are enough for Claude to reach a long list of bookkeeping operations, from inspecting transactions and finding overdue invoices to matching receipts and pulling reports. Their names are:

```
search_tools
execute_typescript
```

These are the tools that the SuperBooks connector exposes to Claude, and the Claude marketplace listing for SuperBooks names them under its Tools heading.